Before writing up the monitoring notes for a Mac-only genomics startup, Hiroshi wanted to know whether the researchers' analysis runs would appear in his process monitoring at all. He had assumed that anything sandboxed would be hidden from the tools on the host.

On a Mac, that assumption is wrong for the Claude Science desktop app. The app runs analysis code in a local sandbox on the member's computer, but on macOS the sandboxed analysis processes run as ordinary child processes. Host-level endpoint detection and response (EDR) tools, the software that watches processes on a device, can see them. This holds for macOS specifically, since Windows uses an AppContainer and Linux uses a separate PID namespace. Hiroshi's notes describe a retired product: access to the standalone app ended on December 16, 2026 (January 8, 2027 for Enterprise), and Claude Science is now in Claude.